**Q: We've built several document Q&A features on the Claude API. For which of them is it most worth having Claude show its sources?**

The Claude API feature for this is citations, which lets Claude reference specific parts of the documents you provide. It is particularly valuable in four situations:

- Users need to verify information for accuracy.
- You work with authoritative documents that users should be able to reference.
- Transparency about information sources is critical for your application.
- Users might want to explore the broader context around specific facts.

Go through your features with those four in mind. A research assistant whose users check claims and then read the surrounding material, for instance, matches both the first and the last.